How hard should the model work after an upgrade? Fatima faces that question twice. Her company sells an agent that converts legacy spreadsheet macros into scripts, which she is moving to Claude Opus 4.8, and a help-center answer bot, which she is moving to Claude Opus 5. Her plan was to copy one setting into both.

The setting is `output_config.effort`, and `/claude-api migrate` recommends a starting point for it based on the target model. The subcommand is part of the `claude-api` Agent Skill bundled with Claude Code. Example recommendations are:

- `xhigh` for coding and agentic use cases on Claude Opus 4.8 and Claude Opus 4.7
- `high`, the default, on Claude Opus 5

The macro converter does coding work on Claude Opus 4.8, so `xhigh` matches it, while the answer bot on Claude Opus 5 begins at `high`. Both values are starting points.